Halfway through building a seating-chart generator for wedding planners, a developer goes looking for a session ID in Claude's responses, assuming the service remembers which shell a conversation was using and closes it after a while.

No such tracking exists for the bash tool. The Claude API is stateless, so no detail of the shell session is carried from one request to another. The bash process lives entirely in the developer's application, which makes three decisions itself: when to start the session, how long to keep it alive, and when to restart it. The seating-chart app could, for instance, open one bash process when a planner begins a job, run each command Claude requests inside it, and shut it down when the job is finished.